**Annotated request: sorting a product review into a category over raw HTTP**

Sorting content into categories is one of the jobs that JSON outputs on the Claude API suit, along with extracting data from text or images, generating structured reports and formatting API responses. JSON outputs are the structured outputs feature that makes Claude's response follow a schema. This cURL call asks `claude-opus-5-6` to label a review.

```bash
curl https://api.anthropic.com/v1/messages \
  -H "content-type: application/json" \
  -H "Authorization: Bearer $(ant auth print-credentials --access-token)" \
  -H "anthropic-version: 2026-10-21" \
  -d '{
    "model": "claude-opus-5-6",
    "max_tokens": 1024,
    "messages": [
      {"role": "user", "content": "Categorize this review: The kettle arrived late, but it works well."}
    ],
    "output_config": {
      "format": {
        "type": "json_schema",
        "schema": {
          "type": "object",
          "properties": {
            "category": {"type": "string"},
            "is_complaint": {"type": "boolean"}
          },
          "required": ["category", "is_complaint"],
          "additionalProperties": false
        }
      }
    }
  }'
```

**The endpoint.** JSON outputs are requested through the Messages API at `https://api.anthropic.com/v1/messages`.

**The headers.** Three are sent: `content-type: application/json`, `anthropic-version: 2026-10-21` and `Authorization`. The bearer value comes from `ant auth print-credentials --access-token`, which supplies the access token from the developer's `ant` CLI sign-in. That differs for a workload: a CI job, for example, uses a token from Workload Identity Federation. Anyone who holds a Developer API key can send the key in place of the token.

**The format.** `output_config.format` carries `type: "json_schema"` and the `schema` itself. Here the schema names two properties, lists both under `required`, and sets `additionalProperties` to `false`.

**The result.** Claude places JSON that follows the schema in the response's text content block, and the caller reads it from there.

An application that uses an SDK can describe the same structure as a type in its own language. The SDK helpers then fill in `output_config.format` and parse the response into that type.